**Auto-follow in Claude Code fullscreen rendering**

Auto-follow keeps the view at the bottom of the conversation as new output arrives in Claude Code's fullscreen rendering, a research-preview mode of the CLI. Scrolling up pauses it, so fresh output no longer pulls you back down. The pause also holds at the end of a reply: when a response finishes streaming, the view remains at the position you scrolled to.